Developers debugging a Zoom Meeting SDK integration on Unreal may run into a wrapper method that does not match, a join or start that behaves unexpectedly, versions that do not line up, or packaging contradictions such as inconsistent changelog links. These four categories are the ones covered by a short troubleshooting page in the partner-built Zoom plugin for Claude, published in Anthropic's knowledge-work-plugins repository on GitHub. That page is titled "Unreal Common Issues".